**Anthropic commercial products: the default on model training**

Anthropic's commercial products, such as Claude for Work, the Anthropic API and Claude Gov, share one default rule about training: Anthropic does not use their inputs or outputs to train its models. The default gives way in two situations. One is when a user explicitly reports feedback or bugs, for example with the thumbs up/down feedback button. The other is when a user otherwise chooses to allow Anthropic to use their data. In those cases Anthropic may train on the user's chats and coding sessions.